**Moving from one client matter to another in ip-legal**

To change which client engagement the ip-legal plugin (from Anthropic's claude-for-legal repository) is working in, one line of the practice-level CLAUDE.md has to change: it becomes `Active matter: <slug>`, where the slug names the matter's folder. Before that edit, the plugin checks for `matters/<slug>/matter.md`; a missing file leads to an offer to run `/ip-legal:matter-workspace new <slug>` instead. After the edit, a summary of matter.md is displayed so the practitioner can verify the correct matter was chosen. All of this is done by:

```
/ip-legal:matter-workspace switch <slug>
```